**Do I have to build the Docker image myself before developing on Anthropic's Computer Use Demo?**

No, the manual build is optional. For the Anthropic Computer Use Demo (the `computer-use-demo` project in anthropics/claude-quickstarts), you can build an image yourself and tag it `computer-use-demo:local`:

```bash
docker build . -t computer-use-demo:local
```

The development `docker run` command names that local image at its end, as `-it computer-use-demo:local`. If you would rather skip the build, replace the image name with `ghcr.io/anthropics/anthropic-quickstarts:computer-use-demo-latest`, which is the same image that the demo's Claude API quickstart runs. The rest of the development command stays as it is with either image.